Speaking to a bank's support agent in one's native language, with the conversation translated in real time, became possible for users of a European neobank in 2024. The bank is bunq, and the translating is done by its AI assistant, Finn. Anthropic's customer story credits bunq as the first bank to launch real-time speech-to-speech AI translation, and notes that app translation into 38 languages accompanies it.